**We sign in with Amazon Cognito and have `.amazonaws.com` in NO_PROXY. That's fine for the Claude apps gateway's connect-by-hostname mode, right?**

No, that entry needs rewriting. Connecting to the identity provider (IdP) by hostname, available on v2.1.331 or later with `oidc.use_proxy: true` and `CLAUDE_GATEWAY_IDP_CONNECT_BY_HOSTNAME=1`, requires the hosts in your IdP's discovery document to stay out of `NO_PROXY` and `no_proxy`. The suffix `.amazonaws.com` matches Cognito, so it breaks that rule.

Replace the suffix with full hostnames for the AWS entries you need, and do it in both `NO_PROXY` and `no_proxy`. In this mode the gateway doesn't check what address a proxied IdP hostname resolves to, so also have the proxy allow Cognito's hosts and refuse names that resolve to loopback, unspecified (`0.0.0.0`), link-local, or cloud metadata addresses.